Nurture flows, onboarding series and drip campaigns all call for several emails in sequence, and Anthropic's Marketing plugin designs and drafts such sequences, among other kinds, through `/email-sequence`. For search work, the plugin combines keyword research, on-page analysis, content gaps, technical checks and competitor comparison into one comprehensive audit, which is started with `/seo-audit`.